Control kinds in claude.ai Security posture differ in what decides a control's result, where a control is one recommended setting or practice.

- An automatic control, such as `sso_enabled`, is decided by an automatic check unless an attestation (a person's recorded statement) is in effect.
- A manual control, such as `oauth_conditional_access`, is decided by a person.
- An information-only control, such as `allowed_invite_domains`, is decided by nothing, so it is reported without a rating.